Three Claude models accept a fixed `budget_tokens` budget and also offer adaptive thinking and effort. For two of them, Claude Opus 4.6 and Claude Sonnet 4.6, model support for the fixed budget is listed as "Yes, deprecated". The third is listed with a plain "Yes", although the fixed-budget setting, called extended thinking (type `"enabled"`), is a deprecated feature of Claude Platform in general. The model without the per-model deprecation label is Claude Mythos Preview.